**Q: I assumed the MCP connectors on claude.ai only work there and that Claude Code can't touch them. Still true?**

That assumption is out of date. Claude Code 2.1.46, released February 18, 2026, added support for using claude.ai MCP connectors in Claude Code. MCP is the open standard that these connectors are built on, and from that release they were usable in Claude Code as well as on claude.ai. A later release added a way to decline them: version 2.1.63 (February 28, 2026) introduced this environment variable to opt out of making claude.ai MCP servers available:

```bash
ENABLE_CLAUDEAI_MCP_SERVERS=false
```

You need 2.1.46 or later for the connector support and 2.1.63 or later for the opt-out.